**Dividing Claude's x by my image width gives bad fractions. What's the right Python function?**

The divisor should be the size Claude resized the image to, not the size you uploaded. `to_relative_coordinates` takes the uploaded image's dimensions, recovers the resized size through `resized_size`, and returns values in [0, 1]. Both functions default to standard-resolution-tier limits. For a high-resolution-tier model, pass `max_edge=2576, max_tokens=4784`, because the wrong limits silently shift every result. Clamp points to the resized dimensions before converting. PDF uploads can't use this pattern, since it needs known pixel dimensions.

```python
import math


def count_image_tokens(width: int, height: int) -> int:
    return math.ceil(width / 28) * math.ceil(height / 28)


def resized_size(width, height, max_edge=1568, max_tokens=1568):
    def fits(w: int, h: int) -> bool:
        return (
            math.ceil(w / 28) * 28 <= max_edge
            and math.ceil(h / 28) * 28 <= max_edge
            and count_image_tokens(w, h) <= max_tokens
        )

    if fits(width, height):
        return (width, height)
    if height > width:
        resized_h, resized_w = resized_size(height, width, max_edge, max_tokens)
        return (resized_w, resized_h)

    aspect_ratio = width / height
    lo, hi = 1, width
    while lo + 1 < hi:
        mid = (lo + hi) // 2
        if fits(mid, max(round(mid / aspect_ratio), 1)):
            lo = mid
        else:
            hi = mid
    return (lo, max(round(lo / aspect_ratio), 1))


def to_relative_coordinates(
    x, y, original_width, original_height, max_edge=1568, max_tokens=1568
):
    resized_w, resized_h = resized_size(
        original_width, original_height, max_edge, max_tokens
    )
    return (x / resized_w, y / resized_h)
```